Google Cloud's Agent Platform is a route for working with Anthropic's Claude models: they can be set up and configured through it. Claude Academy teaches that setup and configuration in its course "Claude on Google Cloud", where it is one of the learning objectives. Taking the course requires a Google Cloud account that has Agent Platform access.